A startup founder hands over five rival companies to include in a funding recap. They are all famous, so she assumes no checking is needed. The funding-digest skill in the S&P Global plugin adds user-supplied companies directly to the company universe, the list to be searched for rounds, but still runs them through pre-validation triage. That triage uses `get_info_from_identifiers` to see whether each name resolves and what its `status` is. The skill's instruction to Claude is firm: "Never skip validation — even well-known brand names can fail silently." A failure of that kind produces an empty result rather than a visible warning, so her five names get the same check as the companies Claude seeds itself.